`anthropic.RateLimitError` in the Claude API Python SDK means that a streaming request was rate limited, and the right response is to wait before retrying. `anthropic.APIConnectionError` means that the connection was lost, and the right response is a retry. Each gets its own `except` clause around the stream, with `client` as the SDK client.

```python
try:
    with client.messages.stream(
        model="claude-opus-5-6",
        max_tokens=64000,
        messages=[{"role": "user", "content": "Analyze this problem"}]
    ) as stream:
        for text in stream.text_stream:
            print(text, end="", flush=True)
except anthropic.APIConnectionError:
    print("\nConnection lost. Please retry.")
except anthropic.RateLimitError:
    print("\nRate limited. Please wait and retry.")
```